A `wait` tool was mentioned in SEP-1686, the Model Context Protocol (MCP) Tasks proposal created on 2025-10-20, as a possible workaround for unreliable agent polling. The context was a deep research tool split into `create` and `get`, where the agent sometimes ended its turn instead of calling `get` again. Giving the model a `wait` tool works around that problem. The proposal named the cost: the model is prevented from doing anything else concurrently.